A hosting engineer named Lucía runs Claude Code for several customer teams on one server. Her nightly backup job needs a path it can predict for each team's session history, regardless of which folder the session started in.

Two Claude Code environment variables give her that path when they are set together at launch:

```bash
CLAUDE_CONFIG_DIR=/srv/tenant-a CLAUDE_CODE_PROJECT_DIR_NAME=work claude
```

Started this way, Claude Code stores that session's transcripts and auto memory under `/srv/tenant-a/projects/work/`. The first part of the path comes from `CLAUDE_CONFIG_DIR`, and `work` comes from `CLAUDE_CODE_PROJECT_DIR_NAME`, which replaces the name otherwise derived from the working directory path.

`CLAUDE_CODE_PROJECT_DIR_NAME` requires Claude Code v2.1.234 or later and is ignored when `CLAUDE_CONFIG_DIR` is unset. Lucía keeps it on the launch line, because Claude Code never reads it from a settings file's `env` block.